The `io.modelcontextprotocol.skills/` prefix in `_meta` is reserved for the Model Context Protocol (MCP) Skills Extension, defined by SEP-2640 (created 2026-04-23, status Final), which serves Agent Skills as MCP resources. Intermediaries MAY attach provenance or verification annotations to skills through `_meta`, but they do so under their own reverse-domain prefix and not under the reserved one. The extension itself assigns no semantics to these annotations.